Sofia tracks spending for a fashion retailer's shopping assistant. She notices that the usage report for the second turn of a conversation shows no cache reads. The developers confirm that they rebuild the system text and tool list for each request.

The `anthropics/commerce-agents` reference has a pattern for this finding, listed in the conversion table of the commerce-builder plugin's `/review-commerce-agent` command. It has four parts: static text and tools built once per process, a context message per turn, append-only history, and three cache marks.

The commerce-prompt-caching skill covers the pattern. The code is in `commerce_common/prompt_assembly.py` and in `build_dynamic_context` in the role's `prompt.py`, the role being shopping or merchant, and there is a byte test in `tests/test_role_registries.py`. The command orders this request row early, because it is config and assembly code and shows in the next turn's usage.